**Will the backup model's answer be charged at fast speed?**

Three questions settle it for an entry with no `speed` of its own. Did the original Claude API request set `speed: "fast"`? Do you have fast mode on the model taking over? Is that model still under its fast mode rate limit? With three yes answers, the attempt runs and is billed at fast speed, and any no means standard speed. This is the default rule of server-side fallback, in which the API passes a refused request to another model.